**What may vary between pages of an MCP list and what may not**

Across the pages of one Model Context Protocol (MCP) list request, freshness time can differ but the caching audience cannot. A server might give early pages of a stable list a longer lifetime and the final page a shorter one, each counted from that page's arrival and cached on its own. Who may cache MUST stay the same throughout, so if page one of `tools/list` is `"private"`, so are the rest. SEP-2549 (created 2026-04-09, Final, a historical record) sets these rules for `ttlMs` and `cacheScope` on results that include `nextCursor`.